**My code ran a tool and has the output. Where do I post it back to a Claude Managed Agents session? I assumed tool results had their own route.**

They go to the same place as user messages. Both are events, and a client sends them into the session with SendEvents:

```
POST /v1/sessions/{session_id}/events
anthropic-beta: managed-agents-2026-04-01
```

The SDK method is `client.beta.sessions.events.send` in Python and TypeScript and `client.Beta.Sessions.Events.Send` in Go, and the SDK adds the beta header itself. The HTTP method matters on this path: `POST` sends events, while `GET` on the same path is ListEvents, which reads them page by page. To follow the session as a stream after sending, open `GET /v1/sessions/{session_id}/events/stream`.